The build file of a public library's Java catalog service still pins an older Anthropic dependency. The service asks Claude for reading recommendations, and its maintainer wants every request recorded alongside the service's other activity.

OpenTelemetry tracing in the Anthropic Java SDK emits a span, a record of one operation, per request. Add `com.anthropic:anthropic-java`, or update it to at least version 3.27.0 if the build already declares it. With Maven:

```xml
<dependency>
    <groupId>com.anthropic</groupId>
    <artifactId>anthropic-java</artifactId>
    <version>3.27.0</version>
</dependency>
```

With Gradle:

```kotlin
implementation("com.anthropic:anthropic-java:3.27.0")
```

If the service doesn't use the OpenTelemetry SDK yet, two more dependencies are needed: `io.opentelemetry:opentelemetry-sdk` and `io.opentelemetry:opentelemetry-exporter-logging`, both at the latest version on Maven Central. Together they supply the OpenTelemetry SDK and a console exporter that prints spans.